**Development tool, monitoring and content delivery hosts in the Claude Code cloud default allowlist**

The default allowed domains for Claude Code cloud environments, active under **Limited** access with **Allow package managers** checked, go beyond package registries. Development tool hosts cover Kubernetes (dl.k8s.io), HashiCorp (releases.hashicorp.com), Anaconda/Conda (repo.anaconda.com), Apache, Eclipse and Node.js (nodejs.org). Monitoring hosts include `*.datadoghq.com`, `*.datadoghq.eu` and api.honeycomb.io. Content delivery hosts include sourceforge.net, packagecloud.io and fonts.googleapis.com. Organizations with the unified HIPAA configuration applied should consult its network access rules.